The AppFolio Realm-X listing in the Claude marketplace addresses access control in a single sentence: "Your AppFolio user permissions securely govern all activity." By that account, what Claude does in AppFolio through the connector is subject to the permissions that the user holds in AppFolio. The claim covers all activity through the connector.